The organization admin portal in Claude for Government is the place where an organization owner manages a single organization within their agency. Its scope is that organization's people, seats and settings, which covers users, roles, seat tiers, usage, billing and Config. The portal deals with one organization at a time. A person responsible for multiple organizations across the agency should use tenant administration instead.